"Did anything go wrong with the reasoning last week?" The developer of a beekeeping advice app cannot answer, because the logs hold only reply text and latency.

The app uses Claude Haiku 5.5 on the Claude API, where preserved thinking checks each replayed `thinking` block against the `system` prompt, `tools` and messages that preceded it. Mismatches should be logged under either value of `prefix_mismatch_behavior`, and the value determines where the evidence appears:

- With `"drop_block"`, the request is served and the reasoning after the edit is lost, so the app logs the `input_transformations` entries.
- With `"error"`, the request fails, so the app logs the 400 errors.

This applies even to causes that the team has knowingly accepted. The setting itself should be explicit, because an unset field can mean the check is only recorded and not applied.